Late in a deployment, Aiko's automation job for a media company's Claude API organization stops on a request involving an outside key. She wonders whether the key is broken or whether trying again would help. The log shows HTTP status 400 with this code:

```
error_code: "external_key_validation_timed_out"
```

Among the Claude API External Keys errors, `external_key_validation_timed_out` means that Anthropic's validation of the External Key did not finish in time, and the request was refused for that reason. A key that fails validation has a separate code, `external_key_validation_failed`. For the timeout, the instruction is to wait a moment and then send the request again, so Aiko adds a short pause and a resend to her job when it sees this code.